Priya maintains an internal reporting tool that already gets spreadsheets from Claude, and the sales director now wants slide decks too. She expects to write a second integration from scratch.

Very little has to change. Anthropic's `pptx` skill, a packaged set of PowerPoint instructions used through the beta Messages API, is requested just like the `xlsx` skill. In the Claude Cookbook tutorial "Introduction to Claude Skills" (October 14, 2025), the code execution tool and the three betas match the Excel request, so Priya edits only the `skill_id` and the prompt in her Python code:

```python
pptx_response = client.beta.messages.create(
    model="claude-sonnet-4-6",
    max_tokens=4096,
    container={"skills": [{"type": "anthropic", "skill_id": "pptx", "version": "latest"}]},
    tools=[{"type": "code_execution_20250825", "name": "code_execution"}],
    messages=[{"role": "user", "content": "Create an executive summary presentation with 3 slides about Q3 results"}],
    betas=["code-execution-2025-08-25", "files-api-2025-04-14", "skills-2025-10-02"],
)
```